Noor, newly responsible for Claude at an architecture firm, tries to change its settings for a Slack workspace and gets a 403 back. She wants to report something more useful to her team than "forbidden".

Update Slack Workspace, the beta Claude API endpoint for Claude Tag settings (`POST /v1/organizations/claude_tag/slack_workspaces/{id}`), lists four error codes under HTTP status 403:

- `api_key_scope_missing`
- `claude_tag_writes_not_enabled`
- `compliance_configuration_restricted`
- `organization_level_scoped_api_key_required`

The code appears in the response body at `error.details.error_code`. Noor prints the body of the failed call, finds that field, and passes the exact code along. If she later scripts the update, she can give each of the four codes its own message and keep a default case, since the general HTTP errors of the Claude API can be returned too.